**Closing instructions in the `moderate_message_with_definitions` prompt**

`moderate_message_with_definitions`, a Python content moderation example for the Claude API, ends its prompt with a reminder and a format specification. The reminder concerns the unsafe categories and their definitions listed earlier in the prompt. The specification asks for only a JSON object, with a Boolean `violation`, a `categories` list, and an `explanation` that appears only when there is a violation. Braces are doubled because the text is an f-string:

```python
f"""It's important that you remember all unsafe categories and their definitions.

Respond with ONLY a JSON object, using the format below:
{{
  "violation": <Boolean field denoting whether the message should be moderated>,
  "categories": [Comma-separated list of violated categories],
  "explanation": [Optional. Only include if there is a violation.]
}}
Do not include markdown formatting or code fences in your response."""
```